A consultant audits Claude spending for two clients with the same script. One is a cruise line whose excursion assistant runs on Claude Platform on AWS; the other is a publisher on a seat-based Claude Enterprise plan. Both results seem incomplete.

The Usage and Cost Analytics API has a coverage caveat for each. On Claude Platform on AWS, a request covers the workspaces of one region only. The consultant lists every region that the cruise line's code uses, queries each of them, and adds the results together.

The publisher's case is different. On a seat-based Claude Enterprise plan, `GET /v1/organizations/analytics/usage` and `GET /v1/organizations/analytics/cost` both reflect usage credits only, and the figures should be read with that limit in mind. Any Claude Enterprise organization also lacks splits by API key, workspace and service tier.